**Q: Work laptop, Windows. `CLAUDE_CODE_GIT_BASH_PATH` points to a real `bash.exe`, I've triple-checked the path and the name, and Claude Code still won't use it. What's left?**

With the path valid and the name among those accepted (`bash.exe`, `sh.exe`, `bash`, or `sh`), the next suspect is endpoint security software. AppLocker, Group Policy software restriction policies, or EDR agents may be interfering with Claude Code. Ask your IT team to add `claude.exe` to the allowlist in the endpoint protection policy, together with the processes it spawns. Name `cmd.exe` and `bash.exe` in the request, since the allowlist needs to cover those child processes as well as the main executable.